**Exact `subject_prefix` values for IAM roles and EKS pods**

`subject_prefix` sits in the `match` block of a federation rule, the Workload Identity Federation resource that decides which identity tokens can be exchanged for Claude API access. Written with no trailing `*`, it holds the rule to one AWS identity. The exact form depends on the workload:

- IAM role: the full role ARN, `arn:aws:iam::<account>:role/<role-name>`, so other roles in the account do not match.
- EKS pod: `system:serviceaccount:<namespace>:<name>`, pinning both the namespace and the Kubernetes service account.